**My agent saves its notes when it's told that old tool results are about to be cleared. Will that work on Claude Sonnet 5.6?**

Don't count on the warning. Context editing, a beta feature of the Claude API, can clear old tool results out of a conversation. Claude Sonnet 5.5 is warned before the clearing happens, while Claude Sonnet 5.6 gets no such warning.

An agent that relied on that notice as its cue to save information has lost the cue, and this difference can affect you without any API error. When you move an agent that uses context editing to Claude Sonnet 5.6, check that it stores the tool results it needs before they are cleared.